"Add domain" is the control, found under Domains on the Claude Console Security page, that an Admin clicks to specify which email domains are allowed to discover and join the organization. Adding a domain is the first of three steps: the Admin adds it to the list, verifies it, and toggles Discoverable on. Personal email domains such as Gmail can't be added, and neither can .edu domains. The list serves organization discovery, which lets people join during sign-up and isn't available when single sign-on (SSO) is enabled.